**Q: We have the Team plan with SSO working. I figured SCIM and API access to Claude Code analytics came along with it. Am I missing a setting?**

You aren't missing a setting, because those features belong to a different plan. Among Claude subscription plans, three features are Enterprise-only: the Enterprise Analytics API, SCIM, and the Compliance API. None of them is available on Pro, Max, Ultra, or Team.

Team does include the neighboring features that make the assumption tempting. SSO is on both Team and Enterprise, but SCIM is only on Enterprise. Likewise, Team gets the Claude Code analytics dashboard and contribution metrics, while the analytics API requires Enterprise. This comparison is for claude.ai sign-ins. Anthropic Console authentication is treated separately and has both the analytics dashboard and API, without contribution metrics.